**Which endpoint returns the read-only flag for Claude Tag?**

*Went through the Claude Tag API, found nothing.*

None does. Claude Tag read-only mode, the organization setting that limits manual Claude Tag changes in claude.ai and Slack, is controlled only from claude.ai. The Claude Tag API (beta, Claude Enterprise organizations only) has no endpoint that reports the mode's state and none that changes it. An organization owner handles all three jobs, which are switching it on, seeing whether it is on, and switching it off. The owner opens Claude Tag's **Slack** page, selects the **Advanced** tab at https://claude.ai/admin-settings/claude-tag/channels/slack?scopeTab=advanced, and looks for **API / Terraform read-only mode**.